In an online retailer's engineering team, one agent writes a search feature and calls it finished, and the agent reviewing it rejects the work for lacking filters. The tech lead realizes the two never shared a definition of finished.

The "Sprint contracts" pattern listed in anthropics/cwc-long-running-agents covers this gap. The builder is the agent that writes the code, and the evaluator is the separate agent that grades it. Under this pattern the two agree, per feature, on what "done" means, and they write that agreement to a file the hook enforces.

Sprint contracts are among the next-layer patterns in the README's "Going further" table. For depth, the README points to two parts of Anthropic's article "Harness Design for Long-Running Application Development": "The architecture" and "Removing the sprint construct."